**A `404` caused by an organization's lack of access to project tags**

A request to list project tag keys can return `404` even when it correctly sends the `anthropic-beta: ce-project-tags-2026-10-09` header. That status is what an organization receives from `GET /v1/organizations/apps/project_tag_keys` (List Project Tag Keys) when it has no access to project tags. Availability is limited: only eligible Claude Enterprise organizations are covered, and the feature is still a beta. The feature in question is the Admin API for project tags, within the Claude Admin API.